**Versions for `drawWebView()`, Camera Mode and `cameraModeMirroring`**

`drawWebView()` and `clearWebView()`, the Zoom Apps SDK Layers API methods that position and hide an app's webview, arrived in Zoom client 5.10.6 with SDK 0.16.11+, according to the version history in the Zoom plugin's Layers API reference. The same table puts Camera Mode, the overlay on a user's own camera feed, at client 5.13.1 with SDK 0.16, and `cameraModeMirroring` at client 5.13.5 with SDK 0.16.